A friend who runs a pottery studio offers to try an unreleased class-description writer. The developer sends over the button that lets a customer's Claude organization take on the bill, and the friend can't complete the link.

The button is part of Linked billing, in Claude Platform OAuth (a Beta Service). Until an app is live, linking is open only to people on the app's **Test users** list. The developer adds the friend's Claude email address to that list, and should make sure it is the address the friend uses with Claude. The person who approves for a test customer's organization also needs its Admin or Billing role. The list restriction applies for as long as the app isn't live.